Her latest paycheck looked smaller than she expected, and Priya, a dental hygienist, wants to compare it with the previous few and understand what was taken out. Her practice's payroll records are in UKG.

The UKG Anywhere plugin for Claude includes `employee-pay-statement-skill`, also called Employee Pay Statement. It shows the pay statements in UKG that belong to the signed-in employee. Priya can ask for the latest statement or the last N statements, where N is a number she picks, such as three. She can also ask for pay over a month, a quarter, a year or a date range, along with totals. Beyond displaying figures, the skill explains earnings, deductions, taxes and taxable wages, which addresses her question about the gap between what she earned and what she received.